**Q: I'm new to this. When the Noteplan plugin from the Claude marketplace edits a note or runs a search, where does that work actually happen?**

On your own device, according to the plugin's listing. The Claude marketplace page for Noteplan states, "All operations run locally on your device." Noteplan is an MCP server for interacting with the NotePlan app on macOS, and the statement is about that server's operations. Because the listing says "all", the claim covers each thing it says the server does: reading, creating and editing notes and tasks, managing calendar events and reminders, searching notes, controlling plugins, themes and templates, and organizing folders, spaces and tags.